The claude.ai API settings page (`claude.ai/admin-settings/api-access`, listed as **API** under **Organization settings**) issues two key types that are easy to confuse. Compliance Access Keys are for the Compliance API. Analytics API keys are for the Claude Enterprise Analytics API and have no access to the Compliance API. The page a key came from therefore does not show which of the two APIs it serves.